Credentials in self-hosted Claude Managed Agents come in three types, and no two of them authenticate the same thing:

- **Server API key:** requests to your server, which is the Managed Agents service as you run it.
- **Inference credential:** the model calls that the server makes to your inference provider.
- **Environment key:** the work queue of one environment and that environment's sessions.

Applications, the `ant` CLI, and the admin CLI hold the first. The server holds the second, and the workers that poll the server hold the third.